# Transports in MCP: stdio and Streamable HTTP

An MCP server gives Claude tools, such as finding and booking meeting rooms. The way an app and an MCP server exchange messages is called the *transport*, and MCP has two main ones: stdio and Streamable HTTP. The choice affects who starts the server and who can use it.

**stdio** is short for standard input and output. In the MCP Python SDK, it is the transport that `mcp.run()` uses when the call names none. Claude Code launches a stdio server on your computer for each session, and you are its only user.

**Streamable HTTP** is built around a URL. Starting the server is your job, and an app then connects to it at that URL. Switching to this transport doesn't share the server by itself: while it runs on your own computer, it remains yours alone. Once it runs on a hosting service, many people can use it.

These transports correspond to the two places an MCP server can live. A local server is one that Claude Code starts on your machine for you only. A server at a public URL accepts connections from other computers, both from Claude Code and from the Claude app.

The difference matters as soon as colleagues want the same tools. Suppose a company's developers use a room booking server in Claude Code over stdio, and other staff want to book rooms from the Claude app on the web or on a phone. Neither a web page nor a phone app can start an MCP server on someone's computer. Serving those people takes three changes: run the server over HTTP, add sign-in, and host it at a public HTTPS URL.